# How to read a Claude Console organization's IP allowlist with curl

These steps fetch the allowed IP ranges of a Claude Console organization, together with their enforcement status, through the IP Allowlist API. The API is in beta.

**1. Choose a credential.** A Claude Console organization can authenticate this call in any of these ways:

- an Admin API key
- an OAuth access token that carries the `org:admin` scope
- a personal key or service account key that is not scoped to a workspace and whose linked account has the admin role

**2. Send the request.** The endpoint is `GET /v1/organizations/ip_allowlist`.

```bash
curl https://api.anthropic.com/v1/organizations/ip_allowlist \
    -H 'anthropic-version: 2026-10-21' \
    -H 'anthropic-beta: admin-ip-allowlist-2026-10-22' \
    -H "Authorization: Bearer $ANTHROPIC_API_KEY"
```

The `anthropic-version` header is optional. The `anthropic-beta` header is mandatory on every call and must contain `admin-ip-allowlist-2026-10-22`. Leaving it out produces a `404`, and an organization that has not been enabled for this beta receives the same `404`.

**3. Read the ranges.** The `ip_ranges` field of the response lists the allowed ranges as strings in CIDR notation. Both address families can appear, as in this value with an IPv4 entry and an IPv6 entry:

```json
["192.0.2.0/24", "2001:db8::/48"]
```

The entries are ordered by their text, so their position in the array reflects a string sort.

**4. Check whether the ranges apply.** The `enforcement` field of the same response states whether the organization's allowlist is enforced.